**Q: I'm brand new to all this and can't afford a lawyer. I think I was wronged, but I don't even know whether I have a case or where to begin. Which part of Courtroom5 deals with that?**

The tool that matches that question is `case_intake_assessment`. Courtroom5 is a plugin in the Claude marketplace that offers civil legal guidance to self-represented litigants, meaning people who go to court without an attorney. Its listing describes this tool as "a case intake assessment that identifies viable claims and first steps." So it addresses two things: which claims are viable, and what to do first. It is one of Courtroom5's three jurisdiction-aware tools, which the listing says cover serious civil matters across all 50 US states. The other two are `deadline_calculator` and `next_step_guidance`.